"Preferred browser" is the setting that determines which browser Claude Cowork uses by default for web tasks. It is found in the Claude Desktop app under Settings > Cowork and has two options: "Built-in browser", the browser in the desktop app's side panel, and "Chrome (Claude in Chrome)", the extension in the user's own Chrome. The default can be switched at any time. Claude uses the preferred browser unless the user asks it to use the other one.